**Limiting exposure of a search vendor key on user devices**

A local user can extract a hosted search vendor's key when all devices running Claude Desktop on third-party (3P) share it for built-in web search. Dedicating a vendor account or team to Claude Desktop confines the damage to billing abuse on that one key. Regulated environments have two further routes: spend caps combined with scheduled rotation, or a key per user. Per-user or per-team keys are supported by Tavily and Exa. The component that fetches a per-user key, and that otherwise hands out the shared one, is the `headersHelper` executable.